**Finding earlier sessions from a TypeScript agent application**

An application that needs to show which sessions already exist, for a single project folder or across all projects, can ask the TypeScript Agent SDK for an overview made of light metadata such as IDs and titles. The function for this job is `listSessions()` from the `@anthropic-ai/claude-agent-sdk` package. It accepts an optional `ListSessionsOptions` object and returns `Promise<SDKSessionInfo[]>`.

```typescript
import { listSessions } from "@anthropic-ai/claude-agent-sdk";

const everywhere = await listSessions();
const oneProject = await listSessions({ dir: "/path/to/project" });
```